If a hillclimb eval report shows a raw key such as `tool_accuracy` as a criterion's name, that metric was given no display text and fell back to its `id`, the required key that `scores{}` uses. Friendlier wording is possible, within a limit: the legend is narrow and truncates with an ellipsis, so 14 characters is the recommended maximum. Supply it through `label` on the `Metric` in the hillclimb/v2 `state.json`.

```json
{ "id": "tool_accuracy", "label": "Tool accuracy", "kind": "float" }
```